An invoice-processing service has two old tricks for predictable output. It makes Claude call a specific extraction tool every time, and in another route it writes the opening characters of Claude's reply itself. The team now wants Claude to reason through messy invoices first.

Both tricks clash with thinking, the step in which Claude works through a problem before answering. The first trick is a forced tool call, and the second is a prefill. In the Claude Messages API, a request that combines either with thinking has one of two outcomes: thinking is skipped, or the API returns an error.

So setting `thinking={"type": "adaptive"}` in Python doesn't give those routes any reasoning while the forced call or the prefill remains. For invoices that need thinking, the team should send requests that use neither.